When an AI agent or Playwright needs to look at one component of the Verifiable React todo app (a workshop sample in anthropics/cwc-workshops) in isolation, it can go straight to a URL. The page there leaves out the app shell and mounts the chosen unit alone in known state, ready to be observed and to have its result read. For a clean screenshot, the URL takes the query `?chrome=0`. Each combination of a unit and one of its render fixtures has such an address, following the pattern `/verify/:unit/:fixture`.